Because AI fills gaps in their knowledge while they supply oversight and direction, engineers can now work effectively across frontend, backend, databases and infrastructure, even in areas where their expertise may have been lacking before. That finding comes from Anthropic's own research. Anthropic's 2026 Agentic Coding Trends Report uses it to support the view that engineers are not being replaced by agents but are growing more "full-stack," able to work across these layers.